**`model`: bare string or object**

`model` is a required top-level field of an agent in Claude Managed Agents (an agent is the stored, versioned configuration that sessions reference by ID). It can be a bare model ID string or an object. The effort level can be set only through the object form, where `id` holds the model ID and `effort` sits next to it. A `POST /v1/agents` body that creates an agent on `claude-opus-5-6` at `high` effort looks like this:

```json
{
  "name": "Code reviewer",
  "model": {"id": "claude-opus-5-6", "effort": "high"}
}
```